**Where does my MCP server get the public key for tokens signed by a self-hosted Claude Managed Agents server, and which key do I pick if there are several?**

Fetch the key set from `<issuer>/.well-known/jwks.json`, where `<issuer>` is the issuer URL at which the server's operator publishes public keys. With the issuer `https://agents.example.com`, that is `https://agents.example.com/.well-known/jwks.json`. One exception applies: if the server sets `jwks_uri`, the key set lives at that URL instead.

To select a key, read `kid` from the token's header and use the key in the set with the same ID. RSA keys use the `RS256` algorithm. Accept the request only when the signature verifies under that key, and only when the other checks pass as well, on claims such as `iss`, `aud`, `exp` and `agent_id`.